**Advice column: an order-status agent on Amazon Bedrock**

*Our agent will run on Claude Managed Agents through Amazon Bedrock with `claude-sonnet-5-6`. It needs to look up orders in our own system, use tools from an MCP server that we already operate, and search the web for carrier announcements. How do these pieces reach it?*

Your platform and model both qualify. Managed Agents tools are in beta (header `managed-agents-2026-04-01`) on Amazon Bedrock, the Claude API and Claude Platform on AWS. The supported models include `claude-sonnet-5-6`, along with `claude-opus-5-6`, `claude-haiku-5-5`, `claude-fable-5-2`, `claude-mythos-5-2`, `claude-opus-4-8`, `claude-sonnet-4-6`, `claude-haiku-4-5-20251001` and `claude-opus-4-5-20251101`.

Which tools are available is something you specify in the agent configuration. Built-in tools, once enabled there, are used autonomously during a session, the stateful resource in which the agent works.

The order lookup fits a custom tool, meaning one that you define. Your application executes it and sends the result back, and the task continues from that result. The MCP server's tools take another route: you give them to the agent through the MCP connector.

Web search is where Bedrock differs. The built-in toolset has two web tools, `web_search` for finding information on the web and `web_fetch` for retrieving the content at a URL, and Amazon Bedrock offers neither of them. For the carrier announcements, the agent can use AWS's Web Search Tool, reached through Amazon Bedrock AgentCore Gateway.